# Deck building in Claude for PowerPoint

Claude for PowerPoint is Anthropic's add-in for Microsoft's presentation application. On December 16, 2026, Anthropic described how its deck building had improved and published comments from two customers, Bain & Company and PwC US.

Anthropic's own claims concern templates, charts and slides. It said that Claude had become better at following a company's templates and at choosing charts that make sense for the data. It also said that Claude can work on several slides at the same time. When it does, the first slide that it builds serves as a style guide for the rest of the deck.

Bain & Company's evidence came from its internal evaluations and from its consultants. Abhirath Sharma, Manager, TSG Product Management at Bain, said: "In internal evals, the improvement of Claude for PowerPoint has been clear, with gains in visual craft as well as basic formatting." According to Sharma, Bain's consultants reported "a notable improvement in understanding layout and slides that are closer to production-ready."

The PwC comment was about how work is divided between people and the tool. Sanjay Subramanian, Anthropic Alliance Leader and Principal at PwC US, said that PwC teams use Claude for PowerPoint inside the Microsoft 365 tools they already rely on every day, to turn complex analysis into clear, compelling stories for clients. People at PwC, Subramanian said, put their effort into "testing the thinking, sharpening the insight and shaping the recommendation", and every deliverable is still reviewed by a human before a client receives it.